In Claude Models on Google Cloud (Anthropic managed), Google Cloud Marketplace has two jobs. During setup, it holds the product listing where you click **Subscribe** and complete the purchase, which requires permission to purchase in Marketplace on your billing account. After setup, it is the place to manage that subscription and its billing. The address is https://console.cloud.google.com/marketplace. If you need help with billing, Google Cloud Support handles those questions.